A testing assistant for a small math library asks Claude to write unit tests, then scrapes the code out of the chat reply with a regular expression and guesses a file name. The scraper breaks whenever the reply holds two code blocks.

The Claude API's text editor tool, `str_replace_based_edit_tool`, has a `create` command that makes a new file with specified content. Three parameters describe it: `command` must be `create`, `path` says where the new file belongs, and `file_text` holds the content to write. Both the location and the content arrive as separate fields in a `tool_use` block, which is Claude's request to run a tool:

```json
{
  "type": "tool_use",
  "id": "toolu_01A09q90qw90lq917835lq9",
  "name": "str_replace_based_edit_tool",
  "input": {
    "command": "create",
    "path": "test_primes.py",
    "file_text": "import unittest\nimport primes\n"
  }
}
```

Because this is a client-side tool, the developer's application writes `file_text` to `path`.